**Q: I got some free credit when Fable 5 stopped being included. Will there be another one for Fable 5.1 or 5.2? And a friend on Enterprise says she never got hers.**

There's no equivalent one-time credit for Claude Fable 5.2 or Claude Fable 5.1. The credit you received was tied to a single change: Claude Fable 5 moving to usage credits (pay-as-you-go usage beyond what a plan includes) in July 2026. Eligible Pro subscribers and eligible standard seats on Team plans qualified for it.

If your friend holds a standard seat on a seat-based Enterprise plan, that explains it, because those seats don't qualify for the one-time promotional credit. The limited-time Fable 5.2 launch offers are a separate arrangement.